The head of research operations at a drug developer has been asked to plan how his company introduces AI across its labs. General advice on adopting new technology seems a poor fit to him, since his scientists work under regulation, and he wonders whether any AI company has worked out a method with organizations like his.

One answer is in "The Enterprise AI Transformation Guide for Life Sciences," published by Anthropic. In that guide, Anthropic says it has developed a proven approach to bringing AI to life sciences organizations, one "built for the realities of regulated science." The company states that it arrived at this approach while working alongside its customers. Calling the approach proven is Anthropic's own description. To read it, he can open the guide at https://claude.com/resources/guides/the-enterprise-ai-transformation-guide-for-life-sciences, where it is listed as a 35-minute read.